Cotality's MCP server lists 21 tools in the Claude marketplace, and every tool name begins with one of six prefixes: `at-`, `clip-`, `hazard-`, `pd-`, `pr-` or `pv-`. The `hazard-` group is the largest with nine tools. It is followed by `pr-` with five, `at-` with three and `clip-` with two, while `pd-` and `pv-` have one tool each.